**Embedded verification loop (Claude Code)**

An embedded verification loop is a check that fires automatically as part of the Claude Code skill that produces the work. Its simplest version is one line appended to the body of that producing skill's SKILL.md file. Delba de Oliveira's article of July 22, 2026, "Building verification loops in Claude Code with skills", demonstrates it with a scaffold-component skill that creates React components. The skill's body closes with this instruction:

```
After creating the component file, run eslint on it and
address any errors before reporting completion.
```